"How much room does this company have left to sell into?" a portfolio manager asks after reading a pitch that quoted one enormous number and nothing else. He wants the figure broken into more useful pieces.

Anthropic's financial-services repository handles this in its initiating-coverage skill, inside the equity-research plugin. In Step 5 (Industry Analysis) of Task 1 (Company Research), the part called "Size the market" tells Claude to establish four measures:

- the total addressable market (TAM)
- the serviceable addressable market (SAM)
- the serviceable obtainable market (SOM)
- the current penetration rate

The manager therefore gets three market sizes and a penetration rate instead of a single headline. The repository states that its outputs are drafts of analyst work for review by a qualified professional and are not investment advice, so verifying the figures remains his responsibility.